An agency owner is about to let a junior designer work on client apps from Claude Code. Three mistakes worry him: credits spent on an accidental build, a half-finished page going public, and a table changed by a careless request.

The Lovable plugin for Claude Code has built-in safety prompts at those three points. The user is asked to confirm before spending build credits, before publishing to a public URL, and before executing any write or schema-altering SQL. Write SQL changes the stored data, and schema-altering SQL changes the structure of the database. For the designer, this means a confirmation appears when `/lovable:build` is about to use credits, when `/lovable:iterate` leads to publishing, and when a `/lovable:db` request would modify data or tables.